Staff at a branch office keep losing their connection in an internal Windows meeting app. Farida, the network administrator, has a list of bare numbers and must decide which ones are hers to fix.

The Zoom plugin's troubleshooting guide for the Zoom Windows Meeting SDK v6.7.2.26830 pairs each general network/server error with a remedy:

- 5: failed to create a data connection; check the network connection
- 15: failed to send the create meeting command; check HTTP request configuration
- 5003: no response from the server in 30 seconds; retry later
- 5004: DNS resolve failure; check the network adaptor
- 103008: server is too busy; retry later
- 103037: too many pending requests; reduce request frequency

Codes 5 and 5004 send Farida to the network. Codes 5003 and 103008 call for a later retry, while 15 and 103037 concern the requests being sent.